An explicit deletion and a configured expiration are the two things that end the retention of a file stored for use with Claude. Until one of them happens, the file is kept. A spreadsheet uploaded as input for the code execution tool, for example, remains stored after the analysis is finished if nobody deletes it and it has not expired. This behavior belongs to the Files API at `/v1/files`, whose status for zero data retention (ZDR) is "Not eligible".